# How a math-proof siege run is organized

math-proof is an Anthropic plugin for Claude Code, listed in the `claude-plugins-official` marketplace under the Apache-2.0 license. It supplies two skills for hard, research-level mathematics problems, `/math-proof:solo` and `/math-proof:siege`. Both accept one fully stated problem, confine their writing to a run folder, switch off Claude Code's web tools while they run, and finish by producing a self-contained file called `proof.md`. This passage concerns the multi-agent skill, `siege`.

In a siege, the user's own session performs no mathematics. Its job, over a period of hours, is to run rounds of sub-agents, and every sub-agent starts fresh. Two roles recur. The judge writes a few self-contained questions each round and maintains a ledger recording what is proved, what is refuted and what remains open. The workers are independent of one another and answer the judge's questions in parallel.

A claimed result has to pass a check before it is accepted. Once a worker's answer contains a complete proof, or a complete disproof, of the goal the judge set, two further workers go through that exact text line by line, and only afterwards does the judge conclude. When the opening rounds fail to reach that point, later rounds assign more workers per round and direct most of them at the single step the proof is still missing.

The `proof.md` from a siege includes a Status section that says plainly what is and is not proved. Even so, the plugin's README warns that the file, whichever skill wrote it, is the model's own account, and that any result it cites from the literature is quoted from memory. The README tells users to read it critically.